A 403 response to a request that changes a Claude Tag Bundle's GitHub repositories can be narrowed down by reading `error.details.error_code` in the response body. The endpoint-specific values for that status are `remote_sessions_not_enabled`, `organization_level_scoped_api_key_required`, `compliance_configuration_restricted`, `claude_tag_writes_not_enabled` and `api_key_scope_missing`. Error handling should also allow for the Claude API's general HTTP errors. All of this describes the beta Update Bundle Repositories endpoint.